**Questions and answers about Cove**

*How does Cove differ from a chatbot?*
Cove gives users a canvas-like visual workspace for thinking alongside an AI collaborator. Ideas are explored visually and non-linearly there, unlike in traditional chatbots or AI assistants. Multiple Claude models sit behind the product.

*Who can change what is in the workspace?*
Both sides can. The user and the AI are each able to edit all content, which lets them build off each other's ideas. When the AI makes a precise edit, it does not have to re-stream a whole answer. At every step, Cove also proposes many possible next steps.

*Can Cove be used next to other work?*
The Cove Sidebar is a browser extension that lets users tap into Claude's reasoning ability alongside their existing workflows. It makes use of Claude's large context window, the amount of material a model can take in at once.

*Does the way the AI sounds matter to Cove?*
Co-founder Stephen Chau highlighted Claude's tone as important. He said the team thinks of Cove as "your AI thought partner," and that in the best collaborative partnerships "the tonality is a big part."

*What did Cove gain by integrating Claude?*
The customer case study published on claude.com reports 30% faster response times compared to previous solutions. It also reports better response accuracy and context understanding, and optimal performance from matching best-fit Claude models to different use cases.